**Can I turn the advisor off partway through a conversation?**

*Once planning is done I don't want more advisor calls. I figured old results in history force me to keep the tool defined forever.*

They don't. In the Claude Messages API you can leave the advisor tool (beta) out of `tools` on a follow-up request. The request is accepted, earlier `advisor_tool_result` blocks stay in place, and the executor model simply can't consult the advisor in that request.

Two things must hold. First, no advisor call can still be pending. Second, keep sending the `advisor-tool-2026-03-01` beta header, because the API requires it to accept those history blocks.

That header doesn't cover thinking blocks. Removing the tool invalidates any already in history, which can cause a 400 error unless you set `thinking.block_binding.prefix_mismatch_behavior` to `"drop_block"` (beta header `thinking-binding-controls-2026-08-01`).